**Q: I've used classic hooks in Claude Code for a long time. Am I right that a personal `PreToolUse` hook returning allow falls outside what sec-default protects?**

You are right. The sec-default mod holds deny rules and asks over a person's plugins by hooking the `tool.check` event, and it does not reach a person's classic `PreToolUse` hook that allows a call. In that case the Claude Code engine raises no ask at all, `tool.check` never runs, and the host is not asked. The mod did not introduce this behaviour: a session with no plugin loaded works the same way.